**Surely one `catch (APIException $e)` handles anything that can go wrong with a Claude API call in PHP?**

Nearly, but there's one gap. In Anthropic's PHP SDK, `APIException` catches the SDK's errors but not a connection that drops in mid-stream. The broad classes, all in `Anthropic\Core\Exceptions`, divide the work like this:

- `APIStatusException`: any error response, and also an error event inside a stream.
- `APIConnectionException`: a connection failure before a response arrives, or a client timeout.
- `APIException`: both of those groups.

```php
try {
    // Claude API call
} catch (APIStatusException $e) {
    // error response or stream error event
} catch (APIConnectionException $e) {
    // no response, or client timeout
}
```

A dropped stream produces the HTTP client's own exception or none, so it needs separate handling.